**Cleaned up the workbook with Excel's tools. Still too big for Claude for M365. Now what?**

Copy the sheets you need into a new workbook and work with Claude for M365 there. This is the fallback once Excel's built-in tools, such as Workbook Statistics, Check Performance, and the Selection Pane, have not brought the file down far enough. If the task involves two sheets out of a large model, a new workbook with only those two gives Claude what the task needs and leaves the rest out. Size matters here because Claude for M365 works inside Excel, and a workbook with under 1 million total used cells across all sheets is the band that works well. Treat that number as a guide, not a sharp threshold.